`processed-data-aggregate-document` holds the results of data processing algorithms in the Allotrope Simple Model (ASM) structure, with peak integration and cell classification as examples. According to the field classification guide of the instrument-data-to-allotrope skill in the Bio-Research plugin, any value that results from an algorithm or processing method applied to raw data goes there. The parameters used by that processing are recorded in an associated document called `data-processing-document`.